To authenticate a Confluence Cloud REST call the way Anthropic's confluence-api skill describes, a client base64-encodes `email:api_token` and sends it as `Authorization: Basic <base64(email:api_token)>`; passing `curl -u` takes care of that encoding. Each call also sends `Accept: application/json`, and a call with a body adds `Content-Type: application/json`. The destination is the site's `/wiki` root, such as `https://your-domain.atlassian.net/wiki`, which the skill (part of the claude-tag-plugins repository) calls `${CONFLUENCE_BASE}`.